Several long data exports run at once through one Model Context Protocol (MCP) connection, and the engineer reading the traffic cannot tell which notification belongs to which export. He has been guessing from timestamps. SEP-1686 (Tasks, created 2025-10-20) removes the guesswork for tasks, which are requests tracked by an ID so that results can be fetched later. Every request, response and notification associated with a task MUST carry the `modelcontextprotocol.io/related-task` key inside `_meta`:

```json
{
  "modelcontextprotocol.io/related-task": {
    "taskId": "786512e2-9e0d-44bd-8f29-789f320fe840"
  }
}
```

Grouping messages by that `taskId` links each one to its originating task for the whole request lifecycle. SEP-1686 documents the experimental tasks feature of the `2025-11-25` specification; the draft specification moves tasks into the `io.modelcontextprotocol/tasks` extension (SEP-2663).